**Restoring access when a Zoom token has lapsed**

Restoring Team Chat API access after expiry starts with the refresh token, which the app uses to refresh its access token. Reauthorization by the user is the likely requirement when the refresh attempt does not succeed. This order of steps is the advice given under the heading "Token Expired" in the Team Chat OAuth troubleshooting guide of the Zoom plugin, a partner-built Claude plugin kept in Anthropic's knowledge-work-plugins repository.